CIM Builder is one of the example uses of the Investment Banking plugin for Claude. It drafts a Confidential Information Memorandum, the document that the abbreviation CIM refers to. The plugin's marketplace listing illustrates it with this prompt: "Draft a Confidential Information Memorandum for a mid-market healthcare company". It is the first of four uses shown on that page.